Dispatch in a computer use integration (`computer_toolset_20260801`, Claude API) means choosing the action to perform for each `tool_use` block. The key is a pair: `name`, which gives the member tool such as `left_click` or `type`, together with `toolset_name`. The block's `input` then supplies the arguments.

```json
{
  "type": "tool_use",
  "id": "toolu_01Ppr3sZ3TnE9m6VUu4RyH2K",
  "name": "type",
  "toolset_name": "computer",
  "input": { "text": "pictures of cats" }
}
```

For this block, the application types the given text on its own container or virtual machine.